The variable is set in the shell, yet the Python SDK script that translates menus for a restaurant-guide site never sees it. Its author ran `eval` on the `ant` CLI's credential output and then launched the script.

`ant auth print-credentials --env` emits .env format. It sets `ANTHROPIC_AUTH_TOKEN`, plus `ANTHROPIC_BASE_URL` if the profile (saved login) has one. The lines are bare `KEY=value` with no `export`, so child processes don't inherit them unless `set -a` turns on auto-export:

```sh
unset ANTHROPIC_API_KEY
set -a; eval "$(ant auth print-credentials --env)"; set +a
python my_script.py
```

The SDK then picks up `ANTHROPIC_AUTH_TOKEN`. The `unset` comes before the `eval` because the API key wins over the token when both `ANTHROPIC_API_KEY` and `ANTHROPIC_AUTH_TOKEN` are set. The token is short-lived and isn't auto-refreshed when passed through an environment variable.